A conference organizer has wide footage of a keynote presenter who paces from one side of the stage to the other. When she crops the middle of the picture to make a vertical version, the presenter keeps walking out of view.

Reframing is the answer, and Picsart Media Studio, a Claude marketplace plugin for creating and editing videos and images in Claude, lists it as one of its uses. The example prompt under "Reframe Videos" is:

"Reframe this video to 9:16, following the speaker instead of center-cropping."

Center-cropping keeps only the middle of the original frame, which is why her presenter disappears. The prompt asks for a 9:16 vertical frame that follows the speaker. She can use that wording for the keynote, and the result is an editable scene that she can refine and render again.